`context.callAgent<string>()` is how the handler of `forward_bugs_to_engineering`, a one-click action template in the TypeScript email-agent demo (anthropics/claude-agent-sdk-demos), obtains an AI analysis of a bug report. It is called on the `ActionContext` with a `prompt` and `maxTokens: 1000`. The prompt embeds the email's `from_address`, `subject` and `body_text`, and it requests five items: steps to reproduce, expected behavior, actual behavior, user environment (browser, OS, version), and error messages or screenshots mentioned.

```typescript
const analysis = await context.callAgent<string>({
  prompt: analysisPrompt,
  maxTokens: 1000
});
```